Business Model Analysis, Step 2 of the company research workflow in the initiating-coverage skill of Anthropic's anthropics/financial-services repository, documents go-to-market as direct sales vs. channel partners, sales cycle length, customer acquisition strategy and distribution model. It also identifies unit economics through four measures: LTV/CAC (customer lifetime value against customer acquisition cost) if available, gross margins, net revenue retention and payback periods.